Consider a Claude Enterprise MCP tunnel Helm release with its egress policy enabled, on a cluster whose network plugin enforces NetworkPolicy, that routes to two MCP servers in its own namespace. Both are allowed with nothing listed. When the operator lists a third server, the namespace-wide allowance stops applying. All three servers, the two local ones included, must now be entries in `networkPolicy.egress.mcpServers`.